**Which tools touch memory files, and what they change**

*Special memory tool needed for self-hosted Claude Managed Agents? Or plain file tools?*

Plain file tools. In a self-hosted sandbox (beta), the worker opens each memory store's directory to the same file tools that the agent uses in its working directory.

A successful `write` or `edit` call changes only the local copy on the sandbox's disk. The worker process uploads that change to the store at its next sync. If you run an SDK worker, meaning `EnvironmentWorker` from the Python, TypeScript, or Go SDK, it also uploads changed files when the session goes idle. Until one of those uploads happens, the store still holds the earlier content.